**Our approval screen has an "Approve all" button. With three tool calls pending in a Claude Managed Agents session on Amazon Bedrock, can I bundle the answers into one request?**

Don't bundle them. In Claude Managed Agents on Amazon Bedrock (beta), a client sends each confirmation in its own request. A confirmation is your response to a tool call that is waiting for approval, so three waiting calls need three requests. The button can stay in your interface, as long as the code behind it loops over the pending calls and sends one confirmation per request.

Make sure that the loop covers every waiting call. While a call waits, the session waits with no time limit until your client responds to the confirmation request or interrupts the session.